An engineer running a logistics dashboard wants a quick shell test before writing a nightly job. She holds a checkpoint, a signed statement covering every entry at signing time, from her organization's Access Transparency transparency log (beta, for eligible customers). Its tree size is 1180, and she wants to request the proof that today's log builds on it.

One curl call to the Compliance API fetches that consistency proof:

```bash
curl --fail-with-body -sS -G \
  "https://api.anthropic.com/v1/compliance/transparency_log/consistency" \
  --data-urlencode "from=1180" \
  -H "x-api-key: $ANTHROPIC_COMPLIANCE_ACCESS_KEY" \
  -H "anthropic-version: 2026-10-21"
```

The value 1180 goes in `from`. The key in `x-api-key` is the same one, with the same scope, that she uses for the Activity Feed, and the version header is `2026-10-21`.